**Can Claude Code run a prompt by itself, say every so often or once at a time I pick? Where would it actually run?**

Yes. The feature is called a scheduled task, a prompt that fires automatically, for instance on a recurring interval or a single time at a set moment. Claude Code has three kinds, and location is what separates them:

- A **cloud scheduled task** runs as a cloud session.
- A **Desktop scheduled task** runs on your own machine by way of the Desktop app.
- A **session-scoped scheduled task** runs inside a session that is open, and `/loop` is one way to set that up.

Decide whether the work belongs in the cloud, on your computer, or within your current session, and the type follows from that.